Workload Identity Federation, launched on May 4, 2026, authenticates workloads to the Claude API with short-lived OIDC tokens in place of long-lived static API keys. The tokens come from your own identity provider. Supported providers include AWS IAM, Google Cloud, GitHub Actions, Kubernetes, Microsoft Entra ID, Okta, SPIFFE, and more. You configure issuers and federation rules in the Claude Console, and the SDK handles token exchange and refresh automatically.